**How to drive a status line from Claude Managed Agents events (Python)**

A chat interface often needs one short line that tells the user what the agent is doing. The `type` of each session event is enough to choose it.

1. Split the type on the dot. Received types use dot notation, and the part before the dot is a namespace such as `agent`, `session`, `span` or `workflow_run`. The stream-only preview events `event_start` and `event_delta` are the exception and have no dot.
2. Show `agent.message` in the transcript, because it holds the agent's text output.
3. Turn `agent.thinking` into a label. The event has no thinking content to display.
4. Keep the two active statuses apart. `session.status_running` means that the agent is actively working, and `session.status_rescheduled` means that a retryable error occurred and the session is ready for the orchestration system to pick up. A separate event, `session.error`, reports an error during processing.
5. Cover grading. In an outcome-oriented session, started with `user.define_outcome` as a rubric-graded iterate loop, three `span.outcome_evaluation_*` events report the grader's progress.

This function takes one event already parsed from JSON into a dict:

```python
LABELS = {
    "agent.thinking": "Thinking",
    "session.status_running": "Working",
    "session.status_rescheduled": "Rescheduling after a retryable error",
    "session.error": "An error occurred",
    "span.outcome_evaluation_start": "Grading started",
    "span.outcome_evaluation_ongoing": "Grading in progress",
    "span.outcome_evaluation_end": "Grading finished",
}

def status_line(event):
    namespace = event["type"].split(".")[0]
    if namespace == "workflow_run":
        return "Workflow activity"
    return LABELS.get(event["type"])
```

A return value of `None` leaves the current line unchanged.